The "Screen Share Raw Data Capture" example in the partner-built Zoom plugin, part of Anthropic's knowledge-work-plugins repository, lists five required C++ headers for the Zoom Meeting SDK for Windows. One is the meeting service header, two sit under `meeting_service_components/`, and two sit under `rawdata/`:

```cpp
#include <meeting_service_interface.h>
#include <meeting_service_components/meeting_sharing_interface.h>
#include <meeting_service_components/meeting_recording_interface.h>
#include <rawdata/zoom_rawdata_api.h>
#include <rawdata/rawdata_renderer_interface.h>
```